**Q: I'm new to phenomenon-based teaching. If I use Anthropic's lesson-plan skill for my high school science class, what actually happens in the first few minutes?**

The lesson opens with a 5–10 minute phase that the `k12-lesson-plan-creation` skill calls Launch Phenomenon. Your grades 9–12 students encounter an observable phenomenon that is complex and socially or scientifically relevant. Each student then independently writes an initial mechanistic explanation, meaning an account of how and why it happens. A quiet room is expected here, since the skill's guidance says "silence is productive." You post the unit's driving question and connect the lesson to the explanatory model the class has been building across the unit, asking what piece of the big puzzle this lesson investigates. Students return to that first piece of writing in the closing Formative Check.